`actor`, a dimension of each Claude Code Analytics API record, names the user or API key behind the activity, and its type depends on the authentication method. OAuth, the most common method, yields a `user_actor` containing `email_address`:

```json
"actor": {
  "type": "user_actor",
  "email_address": "developer@example.com"
}
```

Authentication with an API key yields an `api_actor`, which contains `api_key_name` instead.